`block.type` in the Python SDK is the value to branch on when handling a Messages API response from Claude Sonnet 5.6. Any response can begin with `thinking` blocks, and code that reads `content[0].text` breaks in that case. Filtering by type finds the answer wherever it sits:

```python
for block in response.content:
    if block.type == "text":
        print(block.text)
```

Filtering is for reading only. In a tool-use loop, pass every `thinking` block back to the API unchanged, including the empty ones.